**Q: Our `availableModels` allowlist doesn't include the Opus version `opus` normally resolves to. What does `opusplan` do in plan mode then? We're on Claude Platform on AWS.**

In Claude Code, `opusplan` normally plans with `opus` and executes with `sonnet`. On Claude Platform on AWS, and likewise on the Anthropic API, when `availableModels` blocks the Opus version it would plan with, plan mode picks the newest Opus version the list does allow. With this list, planning happens on Opus 4.6:

```json
["sonnet", "claude-opus-4-6"]
```

One condition applies: the list must also allow your default Sonnet version. When no Opus version qualifies, plan mode uses Sonnet.